**Reviewing a teammate's Go PR: there's an `AsyncTools` field set to an empty struct on a new Managed Agents session. Did they forget to fill something in?**

Nothing is missing. That's how the Anthropic Go SDK turns on async tools for a new Claude Managed Agents session. `AsyncTools` in `anthropic.BetaSessionNewParams` is a union type, and choosing its `OfEnabled` variant is what enables the setting. The variant points to a `BetaManagedAgentsSessionAsyncToolsEnabledParams` value, written here with no fields set:

```go
session, err := client.Beta.Sessions.New(ctx, anthropic.BetaSessionNewParams{
    Agent: anthropic.BetaSessionNewParamsAgentUnion{
        OfString: anthropic.String(agent.ID),
    },
    EnvironmentID: environment.ID,
    AsyncTools: anthropic.BetaManagedAgentsSessionAsyncToolsParamsUnion{
        OfEnabled: &anthropic.BetaManagedAgentsSessionAsyncToolsEnabledParams{},
    },
})
```

Check that the struct is passed as a pointer, with the `&`, and that it sits inside the union.